**Risky prompts and policy violations with behavioral context**

A security team that wants to allow Claude Enterprise while keeping governance in place can watch usage continuously for three things: risky prompts, policy violations, and exposure of sensitive data. Detection of these with behavioral context is the job of AI-DR, short for AI Detection and Response, from Noma Security. The integration depends on the Claude Compliance API, which the organization's Primary Owner, and no other role, can enable.